Five tools deal with checklist items, regression items and triage issues in a team's mobile app releases. Four of them have names starting with create: `create_triage_issue`, `create_regression_items`, `create_regression_step_checklist_item` and `create_checklist_item`. The fifth, `get_checklist_item`, starts with get. They are part of the tool list of the Runway (runway.team) connector for Claude on the claude.com marketplace.